An application on Claude Haiku 4.5 may want earlier turns' thinking blocks to stay in the conversation, although the Claude API strips them by default on that model. Another application, on Claude Fable 5.1, may want the opposite, since the API keeps such blocks by default there and they count toward the context window. Both cases call for overriding a per-model default, and one feature covers both directions: thinking block clearing.